**Someone said clearing fixed their blocked attestation. Will it fix my "couldn't be loaded" one?**

Probably they had the other refusal. The Security posture page in claude.ai has two comment-related messages, and clearing affects them differently.

For a comment the organization cannot see, clearing does end the refusal. The price is the hidden comment, deleted irreversibly, plus the attestation itself if it was still in effect.

For "This attestation may have a comment that couldn't be loaded.", clearing might not end the message, which can stay on every attestation afterward. Any comment on the attestation you cleared is permanently deleted all the same, so you could lose it and remain blocked. Reload the page instead, and contact your Anthropic account team if the message persists.